A 400 error when renaming a Claude Enterprise group, deleting it or editing its membership through the Admin API can mean that the identity provider owns the group. Provider-provisioned groups are read-only, whereas those the enterprise built itself, in claude.ai organization settings or with the API, work with all group endpoints. The group's `source_type` field distinguishes them: `"scim"` for the former, `"direct"` for the latter.